Someone who wants Claude to make short links, keep them managed, follow how often they are clicked and automate the handling of URLs can find a connector for this in the Claude marketplace. The listing belongs to Linkly, which describes itself as a platform for link management and analytics, and it carries an "Add to Claude" button.